A payments developer submits an insert to Snowflake over HTTP, the connection drops before a reply arrives, and she cannot tell whether it ran. Simply sending it again worries her, because the rows might be written twice.

Her worry is justified: POST requests to the Snowflake SQL API v2 are not idempotent by default. The reference in the snowflake-api skill of Anthropic's claude-tag-plugins repository gives the fix through two query parameters. The first attempt carries `requestId`, a UUID. Each retry carries the same `requestId` plus `retry=true`, and Snowflake dedupes against the request ID for 24 hours.

```
POST /api/v2/statements?requestId=...
POST /api/v2/statements?requestId=...&retry=true
```

The ID has to be present on the first attempt, since the retry is matched against that earlier request.